**The add failed, yet the effect is already in place in the Claude Tag Bundle**

A refused request to add a domain entry doesn't always leave work to do. In the Claude Tag API, a beta offered only to Claude Enterprise organizations, a domain entry allows or blocks hosts for a Bundle. If the Bundle already has an entry whose `match` and `action` equal those in your request, that entry does the same job, and you can rely on it without creating another. Take its ID from `error.details.domain_id`. You recognize this situation by status `409` and the code `domain_already_exists`.